Nadia's script that summarises tool permissions crashes with a missing-key error on one agent. The failing entry is a home-made tool for booking meeting rooms, and she cannot tell whether the blank means "blocked" or a broken response.

It means neither. In a Managed Agents agent object, returned by the Claude API's beta endpoint `POST /v1/agents` (header `anthropic-beta: managed-agents-2026-04-01`), `permission_policy` is optional on a tool with `type: "custom"`. The field can be absent when no policy was set, and an absent policy means `always_allow`. When present, it is a `BetaManagedAgentsAlwaysAllowPolicy`, `BetaManagedAgentsAlwaysAskPolicy` or `BetaManagedAgentsAutoPolicy`.

Her Python fix reads the key safely and labels the gap correctly:

```python
for tool in agent["tools"]:
    if tool["type"] == "custom":
        policy = tool.get("permission_policy")
        print(tool["name"], policy if policy is not None else "always_allow (none set)")
```